**Q: What happens if Claude Code's background service tries to start in the middle of an npm global install of Claude Code?**

Claude Code v2.1.246 added a wait for this on npm installations. When the background service behind agent view (`claude agents`, research preview) failed to start while `npm install -g @anthropic-ai/claude-code` was replacing the binary, that release waited up to ten seconds for the install to finish and retried before reporting `EACCES: permission denied`.

A later release, v2.1.257, lengthened a related wait: opening or dispatching a background session while another Claude Code process downloads an npm update kept waiting up to two minutes, then failed with `Claude Code is being updated by npm on this machine`.